**`error.details.unsupported`**

`error.details.unsupported`, when present, names what caused a `thread_unsupported_request` error on a message thread, the beta Claude Messages API feature set with the `thread` parameter. Its values are:

- `context_management`: context management or compaction that threads don't support.
- `cache_control`: more than 4 breakpoints.
- `fallbacks`: the request sets `fallbacks`, and the organization can't use them with threads.
- `hipaa`: HIPAA readiness is enabled.
- `inference_hooks`: Inference hooks are turned on.

A request that meets several conditions gets an error naming only one. The API can add values, so handle an unrecognized one by sending the full conversation without `thread`.

```json
"details": {
  "error_code": "thread_unsupported_request",
  "unsupported": ["cache_control"]
}
```